Two engineers on a cricket-statistics analyst disagree about what to do once a backup model has answered. One wants the original model back; the other wants small requests again immediately. The product uses Claude API message threads (beta header `message-threads-2026-08-12`) with server-side fallback, and a fallback-written turn is never stored. Both engineers must send the full conversation in a new create request with the `server-side-fallback-2026-07-01` beta header, and each preference matches one form of it.

The first form leaves `model`, `fallbacks`, and all other parameters unchanged, which is what the SDK thread helper does. The API stores the new thread only if the requested model answers. Another fallback answer means repeating the step next turn.

The second form starts a thread on the fallback model, without `fallbacks`. The API stores it at once, and the thread stays on that model.